**Q: My loop over `sources` in a Claude Tag Slack channel response reads `.type` on each entry and breaks on `instructions`. Why is that one different?**

`sources.instructions` is an array. In the example response of the Claude API's beta Get Slack Channel endpoint (`GET /v1/organizations/claude_tag/slack_channels/{id}`), `sources` names the settings level behind each value and has one member per setting: `enabled`, `environment_id`, `guest_policy`, `instructions`, `model` and `reply_mode`. Five are single objects, and `instructions` is a list of objects with the same shape, as this excerpt shows:

```json
"instructions": [
  {
    "slack_channel_id": "slack_channel_id",
    "type": "slack_channel"
  }
],
"model": {
  "slack_channel_id": "slack_channel_id",
  "type": "slack_channel"
}
```

Iterate over `sources.instructions` and read `type` from each element.